**Now that I'm using `toolRunner` for my Managed Agents session in TypeScript, can I delete my event loop?**

Keep it. The session tool runner (`client.beta.sessions.events.toolRunner`) runs allowed custom tool calls and sends results, but it doesn't send tool confirmations or show you the agent's messages. Run it beside your own loop.

Your loop sends the `user.message`, displays `agent.message` events, and answers paused calls. Extend its `ask` branch to cover `agent.custom_tool_use`, and leave executing the tool to the runner:

```typescript
case "agent.custom_tool_use":
case "agent.tool_use":
case "agent.mcp_tool_use":
  if (event.evaluated_permission === "ask") {
    await client.beta.sessions.events.send(session.id, {
      events: [
        {
          type: "user.tool_confirmation",
          tool_use_id: event.id,
          result: (await approve(event)) ? "allow" : "deny",
        },
      ],
    });
  }
  break;
```

Here `approve()` is your own decision function, which should deny when the run is unattended.